Prompt responses to Safety Cases, Anthropic's investigation requests in Enterprise Frontier Safeguards (beta), start with an alert for each new case or Safety Notice file. Two approaches leave an Amazon S3 Case bucket unchanged. The scheduled one compares each listing of `review-cases/` and `review-notices/` with the last run's and flags new objects, using `ListObjectsV2`. The event-driven one enables AWS CloudTrail data events for those prefixes and matches `PutObject` and `CompleteMultipartUpload` in Amazon EventBridge. With events, check the file's `status`, since an overwrite such as a case closing can match again.